**Code execution is basically a calculator, yes?**

*I skipped the code execution tool on Claude Platform because I figured it was only there for arithmetic, and my lab-results project needs more than sums. Did I misjudge it?*

You did. The tool runs Python and Bash code in a sandboxed container, and running code supports three jobs that go well past arithmetic:

- **Analyzing data.** Claude can run code over your measurements, for example to group them by experiment.
- **Generating files.** The code can produce a file as its output, such as a summary table.
- **Iterating on a solution.** Claude can run an attempt, look at what came back, revise the code and run it again.

A lab-results workflow could use all three in one task.